**Q: I'm writing one logging hook for several events in the Python Agent SDK. Which fields can I read no matter which event fired?**

Three string fields are always there. In `claude-agent-sdk`, a hook callback receives an input dictionary describing the event, and all hook input types share the fields of a `TypedDict` called `BaseHookInput`. Its required keys are `session_id`, which identifies the current session, `transcript_path`, which is the path to the session transcript file, and `cwd`, which is the current working directory. All three have type `str`.

A helper like this one can therefore take the input of any hook event:

```python
def log_line(hook_input):
    return (
        f"{hook_input['session_id']} "
        f"{hook_input['cwd']} "
        f"{hook_input['transcript_path']}"
    )
```

The remaining `BaseHookInput` fields are optional, so don't assume those are present.